The weekly report from a fitness-app team's transcript exporter lists plenty of laptop sessions, yet none of the Claude Code work done in the cloud, including a scheduled changelog job. The developer suspects a pagination bug.

The cause is coverage. The Compliance API has two session endpoint families for Claude Enterprise: local, for sessions on users' machines or in Claude add-ins, and remote, for Cowork in the cloud, Claude Tag in Slack and the new projects experience. Neither returns Claude Code cloud sessions unless they belong to a project in the new projects experience. Each run of a Claude Code cloud scheduled task is such a cloud session, so the endpoints usually don't return those runs either.

A run that belongs to a project in the new projects experience can be returned, and `project_ids[]` is the relevant filter. Coverage of the new projects experience is in beta.